**Operator service account and default workspace both archived**

A Linked billing app (Claude Platform OAuth, beta) depends on an operator service account, which bills linked customers, and a default workspace, where requests with customers' own access tokens run. An archived operator service account is normally replaced in the Claude Console. If the app's default workspace is archived too, the Console can't select a new service account. The fix in that case is to contact Anthropic support.